The tres-export-3rd-party-contacts skill in the TRES Finance plugin for Claude Code leaves the labeling step to the user. Once the workbook is exported, the user opens the "Contacts" sheet and fills in a Contact Name for each address they recognize. Adding a Contact Tag is optional; example tags are `Exchange`, `Vendor` and `Treasury`. When finished, the user uploads the sheet back into TRES with the contacts import skill.